A person who wants Wiley research articles available in their own Claude account should have their Wiley account ready, because that is the account used for authentication. The process begins under Settings > Connectors, where the user clicks "Connect" and then completes the Wiley sign-in instructions. This is how an individual sets up the Scholar Gateway connector, a Beta integration that needs a Wiley subscription.